**`mv` and `install`: commands to avoid on a Docker Compose tunnel**

`mv` and `install` replace certificate files in a way that the proxy doesn't see on a Docker Compose install of a Claude Enterprise MCP tunnel. Use `cp` from the deployment directory, with `/path/to` changed to the directory that holds the new files:

```bash
sudo cp /path/to/tls.key data/tls.key && sudo cp /path/to/tls.crt data/tls.crt
```

If you already used `mv` or `install`, and the `mcp-proxy` log shows neither a reload nor a failure, create both containers again. They start with the new files.